**A 1M token window by default**

A workload that needs a 1M token context window as the default, 128k max output tokens, and thinking enabled from the start could be served, as of July 24, 2026, by a newly launched model. It ran on Claude in Microsoft Foundry, Claude Models on Google Cloud (Google managed), Claude Platform on AWS, Claude in Amazon Bedrock, and the Claude API. Pricing equaled that of Claude Opus 4.8, $5 / $25 USD per million tokens, while the model was a step-change improvement on it. The 1M window is also its maximum. That model is Claude Opus 5 (`claude-opus-5`).